User profiles on Claude Platform have fields such as `name` and `metadata`. These fields are encrypted with Anthropic's key, not with the key that an organization supplies through customer-managed encryption keys (CMEK). The feature stays available under CMEK, with one piece of guidance: don't store sensitive personal data in profile `metadata`.